**Q: In what order do I test several candidate speedups for a Claude API workload: stacked one after another, or some other way?**

Work in two stages. First, run every candidate by itself against the current setup, so each comparison has exactly one difference. Say you're considering structured outputs, concurrent read-only tool calls and a trimmed prompt: that means three separate comparisons with today's configuration. Second, take only the candidates that helped and run them together.

The second stage can't be skipped, because latency effects don't simply add. The combined saving has to be measured, since summing the individual savings won't reliably predict it. Stacking changes cumulatively from the start skips the first stage, so you never learn what each one does against the setup you actually run today.